A school administrator on a Claude Team plan finished a plugin for drafting parent newsletters. He wants it in the place where all staff can be given access, and he has been searching the share dialog for an "everyone" choice that isn't there.

The action he needs is **Publish to org**, which sends a Claude plugin to the organization's library. He goes to his plugins list at `https://claude.ai/customize/plugins/yours`, opens the plugin, and selects **Publish to org** at the top of its page.

What follows depends on the **Publishing** setting an Owner has chosen. **Requires review** sends the plugin to an Owner for approval. **Open** publishes it without review, after the security scan passes where the organization scans what members publish. Under **Off**, the button doesn't appear. Publishing is available on Team and Enterprise plans.